**Can we have more than one team on the Claude Team plan?**

*We have two departments that want separate Claude teams. Possible?*

It is. With Claude Team plans, you get multiple teams by purchasing multiple Team plans, so two separate teams means buying two Team plans. To set up another one, go directly to Claude's team creation page and begin by giving the new team a name.

This route applies to Team plans. Claude Enterprise works differently: a company interested in buying multiple Enterprise plans reaches out to Anthropic's Sales team instead.